# Self-test: Anthropic's Claude Enterprise case study on Zapier

Each prompt is followed by its answer.

**1. State the share of Zapier employees who had adopted AI, and its significance.**
The case study reported 89% adoption across all employees. This was the highest in the company's history.

**2. Compare the number of internal AI agents with the number of staff.**
Zapier had deployed 800+ AI agents internally, so the agents outnumbered the employees.

**3. Give the growth figure listed among the key results.**
Anthropic app usage showed 10x year-over-year growth.

**4. Explain what the case study says about customer activity on the Anthropic integration.**
The Anthropic integration on Zapier processed 10 times more tasks than in the previous year. The case study ties this to Zapier's users building workflows that use Claude for their own businesses.

**5. List the kinds of content that Zapier's product marketing team produces with Claude.**
The team uses Claude extensively for customer-facing content, including blog posts, social media and keynote presentations.

**6. Put the steps of that team's automated workflow in order.**
Claude first drafts the content. It then saves the draft to Google Docs, and finally it notifies team members in Slack so that they can review it.

**7. Identify the speaker and the context: "AI makes it much easier to turn ideas into reality."**
The speaker is Reid Robinson, Lead Product Manager of AI at Zapier. He sees AI as a powerful tool for anyone wanting to start a business, and he is excited that it can help people with no technical background build companies of their own.